A marketing lead named Tomás is writing a short onboarding note for new hires who will ask Claude for campaign drafts in Slack. He wants one accurate sentence about what kinds of models they can pick from.

His team uses Claude Tag, which puts Claude in Slack and is available on Team and Enterprise plans, not on individual plans or for third-party deployments. Its model options include Opus and Sonnet models. The exact ones are drawn from the models the organization allows, so another company may see a different set.

Opus and Sonnet are model families, and a new hire can name a family instead of a version. A request such as "use the latest Opus here" switches the thread to the newest Opus model the organization offers. For the precise versions, Tomás can point people to `@Claude what models can I use here?`